A retail analyst preparing a note on apparel brands wants a dated example of a clothing company that helps people buy whole outfits online, rather than one shirt or one skirt at a time. J.Crew provides one. On November 12, 2026, it launched Style Advisor, an AI stylist on JCrew.com that uses Claude. Its purpose is to help customers shop by complete outfit instead of by individual product, so a recommendation arrives as a full look. For the analyst's note, the key details are the company (J.Crew), the product name (Style Advisor), the site where it runs (JCrew.com), the underlying AI (Claude) and the launch date of November 12, 2026.